**Helm, Argo CD, `kubectl apply` and Kustomize for Claude Enterprise MCP tunnels**

Helm, Argo CD, `kubectl apply` and Kustomize are the four ways to put the tunnel stack of a Claude Enterprise MCP tunnel onto a Kubernetes cluster. An engineer runs the deployment, entering the commands in bash or zsh. That engineer does not handle the claude.ai side: creating the tunnel and its tokens belongs to an Owner, meaning someone with the Owner or Primary Owner role. These four tools apply to Kubernetes only, and a Linux host is set up with Docker Compose.